A beekeeping supply shop answers hobbyists' questions through a chat widget. Its developer wrote a rule that counts the words in each question and adds "reason carefully first" to the prompt when the count passes fifty. Short but tricky questions about swarming slip under the rule, and long simple ones trigger it.

On Claude Haiku 5.5 (`claude-haiku-5-5`), the model already makes that decision. Adaptive thinking, in which the model determines when to think and how much, is on by default, so a request does not have to switch it on. The developer's control is the `effort` parameter, which steers how deep the thinking goes. On the Claude API, `effort` defaults to `medium` for this model. The shop can drop the word counter and pick an effort level for the widget, remembering that thinking effort is one of the things that affects response time.